A Claude app feature that queries a database, searches an index or reads a customer's private documents relies on live state outside the app, and an eval run against that state is not reproducible on its own. Identify the dependency at the beginning of eval design, since the later choices turn on what is available to stand in for it. The stand-ins are fixtures or a test instance.